Orphaned agent objects piling up, creation latency on every run and versioning that no longer serves its purpose are symptoms of one mistake in Claude Managed Agents code. A fresh agent is being made by each script run, request handler or cron tick. The offending call is `agents.create()`; move it into setup that executes once, and save the resulting ID for reuse.

```python
# Python SDK anti-pattern: runs on every cron tick
def nightly_job():
    agent = client.beta.agents.create(name="Nightly", model="claude-opus-5-6")
```